A controller and a paralegal are drafting one house style together and disagree, because spreadsheets and contracts need different things. The sample `REFERENCE.md` in the applying-brand-guidelines custom skill of Anthropic's claude-cookbooks repository shows a way to handle this: its guide for the fictional Acme Corporation includes department-specific guidelines alongside the company-wide rules. Finance documents always right-align numbers in tables, put negative values in parentheses, as in ($1,234), and include data source citations. Legal documents use numbered sections (1.0, 1.1, 1.2), include document control information and get a "Confidential" watermark when needed, so the watermark is conditional rather than required on every file. Copying that layout, the controller and the paralegal would each write a short list for their own department under a shared guide.